**Q: How bad is it if someone intercepts and alters an MCP Server Card in transit? I'm wondering whether my client is now trusting something an attacker can rewrite.**

SEP-2127 (created 2026-01-21) addresses this man-in-the-middle case in two ways. First, MCP Server Cards, the public metadata documents that describe a remote Model Context Protocol server, SHOULD be served over HTTPS with certificate validation.

Second, cards are advisory. Clients verify what a card claims against live runtime metadata from the server. For that reason, the proposal concludes that a compromised card primarily affects discoverability rather than security. The conclusion rests on that verification step, so build your client to check the card's claims at runtime instead of treating them as settled.